A retail company has finished a migration, and Daniel, its cloud operations lead, is clearing out leftovers. One federated identity entry in the company's Claude organization is no longer wanted, but he cannot find a delete call for it.

For a federation issuer, the Claude API's beta organization reference offers create, list, get, update and archive. No issuer endpoint uses DELETE. The one Daniel needs is Archive Federation Issuer, a **POST** to the issuer's path with `/archive` at the end:

```
POST /v1/organizations/federation_issuers/{federation_issuer_id}/archive
```

He replaces `{federation_issuer_id}` with the ID of the issuer he is retiring. The request requires an OAuth access token with the `org:admin` scope. That token comes from `ant auth login --scope org:admin` or from a workload identity federation rule, and an Admin API key cannot stand in for it.